Her pipeline ran twice this month, yet the history of a ski resort's lift-schedule add-on for Claude shows five new entries. The developer suspects a retry bug and considers writing code to overwrite duplicates.

The Plugins API for Claude Enterprise organizations has a simpler explanation to check first. Every upload of a plugin creates a new version, and it does not matter where the upload came from. A request through the Plugins API makes one, and so does an upload that a colleague performs in claude.ai. For plugins in a Git-connected marketplace, a Git synchronization is the third route.

Overwriting is not an option, because versions are immutable: a correction becomes another version. She can review the entries with `GET /v1/organizations/plugins/{plugin_id}/versions`, using an Enterprise Admin API key that carries the `read:plugins` scope.